**Does the Zoom plugin's in-client OAuth sample renew access tokens a little before they actually run out? That's how I remember it working.**

Yes. The example in the zoom-apps-sdk skill (anthropics/knowledge-work-plugins) defines a middleware function, `ensureAuthorized(req, res, next)`, that refreshes a token expiring within 5 minutes. The margin appears as 300000 milliseconds added to the current time:

```javascript
// Refresh if expiring within 5 minutes
if (req.session.tokens.expires_at < Date.now() + 300000) {
  try {
    await refreshTokens(req);
  } catch (error) {
    return res.status(401).json({ error: 'Token refresh failed' });
  }
}

next();
```

`refreshTokens(req)` is the example's helper that sends the stored refresh token to `https://zoom.us/oauth/token` and saves the new tokens in the session. After a successful refresh, or when none is needed, the middleware calls `next()` so the request continues.